`_browser_state` (Python) and `browserState` (TypeScript) both supply the state report that Claude's beta browser toolset requires from a driver, the class that operates the browser. They attach in different ways. A Python subclass of `BetaAbstractBrowserToolset20260801` defines `_browser_state` as a method that takes a call context. A TypeScript subclass hands `browserState` to `super()` as a function inside its constructor. In the Python method below, `self._tab_entries()` is a helper of your own and `self.backend` is your browser wrapper.

```python
def _browser_state(self, context: BetaToolsetCallContext) -> BetaBrowserState:
    return BetaBrowserState(
        tabs=self._tab_entries(),
        state_changes=self.backend.drain_changes(),
    )
```